**Finding out when a claude.ai sign-in ends**

An app running on a stored claude.ai sign-in may want to know when that sign-in ends. Version 0.3.318 of the Claude Agent SDK for TypeScript put this information on result messages. It is carried in an optional field, so a given result message may not include it. The field is named `credential_expires_at`.